**My RAG bot has a knowledge base search tool, and I want the lookup to happen on every question. How do I guarantee that in the Messages API?**

Force the call with the `tool_choice` parameter, naming your tool. This Python SDK example uses `claude-opus-5`; `knowledge_base_tool` is your custom tool definition named `search_knowledge_base`, `client` is an `Anthropic()` client, and `messages` holds the user's question.

```python
response = client.messages.create(
    model="claude-opus-5",
    max_tokens=1024,
    tools=[knowledge_base_tool],
    tool_choice={
        "type": "tool",
        "name": "search_knowledge_base",
        "disable_parallel_tool_use": True,
    },
    messages=messages,
)
```

With the tool call forced, retrieval runs each time. You then run the search and return the hits as `search_result` blocks, which Claude can cite when citations are enabled.